**`enforced` and `effort_level_enforced`**

These booleans belong to the `default_model` setting in the Compliance API's effective organization settings response (GET `/v1/compliance/organizations/{organization_id}/settings`). `enforced` reports whether the organization-wide default model applies to new conversations even for members who chose another model before. `effort_level_enforced` reports whether the setting's `effort_level` applies to new conversations that use the default model, even if the member previously picked a different level. Enforcement is not the whole picture, because the model and effort level a member starts with can also depend on the product and on other settings.